**Interview question with a model answer: a slow research agent**

*The question.* "A single Claude Opus 5.5 agent on the Claude API does deep research at `medium` effort, and users say it takes too long. Name two ways to speed it up and tell me what each costs."

*A strong answer.* One option keeps `medium` and makes the agent time-aware: append a sentence saying that time matters and show an elapsed-time clock, like `[elapsed 252s]`, on every request. On DRACO, a benchmark of 100 research tasks scored from 0 to 100, Anthropic measured 47% less time and 60% lower cost on the typical (median) task. Average cost per task went from $1.13 USD to $0.44 USD, and the score fell 4.1 points, with a 95% interval of 2.9 to 5.2.

The other option is `low` effort. It saved more time and more cost, with the typical DRACO task taking 84% less time, but the score landed 13.3 points under `medium`. The time-aware `medium` agent finished 9.2 points ahead of `low`.

*Follow-up: "Would the first option save as much on other work?"* It did not on HLE (Humanity's Last Exam, expert-written questions with exact answers), where the typical question took 14% less time and cost 9% less.

*Follow-up: "Is 47% what a customer would see?"* It is probably slightly generous. Those runs sent each agent's tool use through an internal Anthropic safety check that customers' requests skip, and it added time to each request. The single agent lacking the sentence and clock issued roughly double the requests on DRACO, so it paid that delay more often; for Anthropic's team configuration the gap was about a third.

*What the interviewer listens for.* A score loss attached to each saving, and the benchmark named beside each number.